**Reading every Claude Academy enrollment across pages**

A full list of an organization's Claude Academy enrollments can span several responses from the Admin API's `GET /v1/organizations/academy/enrollments`. Each response indicates where to continue in `next_page`, and a `null` there means that nothing is left to fetch. Until that happens, repeat the request, keeping filters and sort order unchanged, and pass the value you just received as the `page` parameter.